Apollo GraphOS Tools is a hosted MCP server that appears in the Claude marketplace as the plugin "GraphOS MCP Tools". Its job is to give AI coding agents direct access to two bodies of material: Apollo's official documentation and the Apollo Connectors specification. The marketplace listing summarizes the plugin in one line: "Search Apollo docs, specs, and best practices".